**Security > Access and data control > API controls > Settings** is the Google Admin console location of the **Unconfigured third-party apps** setting, which affects the Claude Console of Claude Models on Google Cloud (Anthropic managed). With any value other than **Allow users to access any third-party apps**, Google can block people rather than present the consent screen. Separately, an administrator who restricts Google services might also need to allow the Claude Console app.